A travel-itinerary startup is deciding between Amazon Bedrock and Claude Platform on AWS, assuming both offer the same models. Its planner uses Claude Sonnet 5.6, and it needs early trip chatter summarized while reasoning about the latest bookings stays valid.

That need is met by compaction with preserved thinking, a beta in the Messages API where the API writes the summary and thinking blocks in turns kept afterward can survive. The two AWS options differ for this feature. Claude Platform on AWS supports Claude Fable 5.2, Claude Opus 5.6, and Claude Sonnet 5.6, while Amazon Bedrock lists none of those three. Both list Claude Fable 5.1, Claude Opus 5.5, Claude Sonnet 5.5, and Claude Haiku 5.5.

To stay on Claude Sonnet 5.6, the startup picks Claude Platform on AWS over Bedrock and sends the `compact-2026-09-04` beta header.